Two freelancers split a project to put Zoom meetings on a client's website. One pasted in a script tag from a CDN, the other installed a package from npm, and now their halves of the page call different objects and do not work together.

The Zoom Meeting SDK for web comes in two integration modes. Web Client View is loaded from a CDN and used through the global `ZoomMtg`. Web Component View is installed through npm and used through `ZoomMtgEmbedded`. The first step of the Meeting SDK runbook in the Zoom plugin (from Anthropic's knowledge-work-plugins repository) is to confirm which of these modes the app uses, and it warns against mixing APIs between them.

The freelancers need to agree on one mode and remove the calls that belong to the other. The same runbook also lists a mode mismatch among the things to check when the UI is black or blank.